Staying on an API version older than `2026-10-21` doesn't guarantee that every Messages API parameter in existing code is accepted. A request to Claude Mythos Preview, or to a Claude 4.7 or later model, may come back with a 400 error on those older versions if it sends `temperature`, `top_p` or `top_k`. From `2026-10-21` onward, the same parameters produce that error on every model.